**Listing, adding and changing emergency addresses in Zoom Phone**

To see the emergency addresses in Zoom Phone, an integration sends GET to `/phone/emergency_addresses` (`listEmergencyAddresses`), and to add one it sends POST to the same path (`addEmergencyAddress`). Work on one address goes through its ID: GET reads the details (`getEmergencyAddress`), PATCH updates it (`updateEmergencyAddress`) and DELETE removes it (`deleteEmergencyAddress`).

```
/phone/emergency_addresses/{emergencyAddressId}
```

These five calls make up the Emergency Addresses tag in the Zoom Phone API reference, the file `skills/rest-api/references/phone.md` in the partner-built Zoom plugin of anthropics/knowledge-work-plugins.